Because a context window (everything the model can see at once) is a hard cutoff, a long Claude Code session needs a way to keep going as it approaches the limit. Claude Code handles this automatically: it condenses the task being worked on into a shorter description, and work resumes from that description in a new context window. A user does not have to wait for the automatic trigger and can start the process manually. Anthropic calls this compaction.